**If the Stop hook on our remote Claude Code test runners POSTs Claude's replies somewhere, what do I run on the receiving end? I assume it has to be a public URL that Anthropic can reach.**

It doesn't. The hook executes on your own infrastructure, so the endpoint only needs to be reachable from your runners. As for what to run, anything works that accepts the POST and holds the reply until the test asks for it. A small HTTP listener inside the CI job is one option, and a webhook receiver you already operate is another. The hook posts to `$E2E_REPLY_URL/$sid`, where `E2E_REPLY_URL` is the address you set on the runner and `$sid` is the session ID. Self-hosted environments are in public beta on Team and Enterprise plans.